Defenders need to locate and repair flaws in their own code ahead of adversaries, because finding and exploiting vulnerabilities is becoming easier for models. That was Anthropic's stated belief as of May 27, 2026. The company called the effort critical and high stakes, while adding that if it is done right it begins a more hopeful shift in which vulnerabilities get fixed before attackers use them. These views close its guide "Using LLMs to secure source code."